Sales reps use a meeting-prep tool on the Claude API that writes a briefing, and they typically ask a follow-up three minutes after it finishes. The developer logged that idle time, concluded it was comfortably short, and still sees the product catalog rebilled at the write price.

The log measures the wrong interval. A prompt cache entry's lifetime counts from the start of the request that writes or reads it, so generation time is included. A three-minute briefing plus a three-minute pause makes a six-minute start-to-start gap, past the default 5-minute TTL.

The number to track is the time between the starts of requests sharing the prefix. Under 5 minutes, the 5-minute TTL is cheaper. From 5 to 60 minutes, `"ttl": "1h"` pays off, although on Claude Fable 5.2, Claude Fable 5.1 and Mythos counterparts a `max_tokens: 0` keep-alive usually costs less.